A platform engineer at a logistics company has made a few test calls to Claude's Compliance API and now has to turn the script into a production service. Her planning ticket lists endpoints, but she can't tell what is left to decide.

A production integration makes three design choices, and all three are independent of the endpoints themselves:

1. **Consumption:** how the service reads the Activity Feed, the API's record of activities in the organization. The two supported patterns are window polling and cursor-driven incremental reads.
2. **Correlation:** how its output lines up with events in the company's security information and event management (SIEM) system.
3. **Retention:** where long-term copies of activity and content live.

Knowing which URL to call settles none of these, so she replaces the endpoint list with three design tickets, one for each tradeoff.